The Console interface for Claude is excluded from HIPAA readiness, which is Anthropic's arrangement for processing protected health information (PHI) through supported Claude API features. One related action is supported there: enabling HIPAA readiness from Claude Console settings. Usage through the Console interface is a separate matter, and processing PHI through the Console is not covered even though the setting is switched on in that same place.